A retired teacher finds an email from Claude inviting him to an artifact, sent from an address he doesn't recognize. He doesn't want it, and he'd rather not start an exchange with the sender.

Claude lets recipients report an invitation they didn't expect. He can click "Report this invitation" in the email, or "Didn't expect this? Report this invitation" on the invitation page.

Reporting declines the invitation, and the person who sent it isn't notified. It also has a lasting effect: after he reports, that person can't invite him by email again. Because of that, he first checks the inviter's email address, which the message shows, in case it belongs to an acquaintance. Email invitations to artifacts are in beta.